Four areas of analysis are assigned to the sample reviewer in the plugin-dev AI-Assisted Agent Generation Template. Security covers the OWASP top 10 and input validation; code quality covers duplication, complexity and clarity; best practices cover error handling, logging and testing; and project-specific standards come from CLAUDE.md. The instructions sit in a system prompt that runs from a role statement through "When to invoke", "Your Core Responsibilities", "Review Process" and "Output Format", and belongs to the agent `code-quality-reviewer`.